Élodie develops accounting software on Windows, with git set to French. After updating Claude Code, she notices that an error from a git step that Claude Code ran by itself appears in English, and she wonders whether that is a fault.

It is part of a change in Claude Code 2.1.309, which has two halves. On Windows, the release improved the speed of many git commands that Claude Code runs for itself. On every platform, errors from those commands now show in English even when git is set to another language.

Both halves apply to Élodie, since she is on Windows and her git is not set to English. A coworker on another platform would also see those errors in English, but the changelog lists the speed improvement for Windows only.